# Worked example: ranking ten categories

Suppose a DataFrame `df` holds ten rows, each with a `category` and a `metric`, and the question is which categories rank highest. This example follows the `data-visualization` skill from the Data Analyst plugin in Anthropic's knowledge-work-plugins repository.

**Ruling out the pie.** The skill advises bar charts over pies because humans are bad at comparing angles. It tolerates a pie only with fewer than 6 categories and when a rough comparison matters more than exact proportions, so ten categories fail the test. A donut chart shares the same fundamental issues and is reserved for a single KPI display at most.

**Picking the bar direction.** Vertical bars are the skill's best choice for comparison across categories, with horizontal bars for many categories or a lollipop chart as alternatives. For ranking, the horizontal bar chart is the first choice. A dot plot is an alternative, as is a slope chart when two periods are compared.

**Choosing a color.** The skill defines a six-color categorical palette that it labels colorblind-friendly, alongside `PALETTE_SEQUENTIAL = 'YlOrRd'` and `PALETTE_DIVERGING = 'RdBu_r'`. The bars take the first categorical color, `#4C72B0`.

```python
PALETTE_CATEGORICAL = ['#4C72B0', '#DD8452', '#55A868', '#C44E52', '#8172B3', '#937860']

fig, ax = plt.subplots(figsize=(10, 6))
df_sorted = df.sort_values('metric', ascending=True)

bars = ax.barh(df_sorted['category'], df_sorted['metric'], color=PALETTE_CATEGORICAL[0])

for bar in bars:
    width = bar.get_width()
    ax.text(width + 0.5, bar.get_y() + bar.get_height()/2,
            f'{width:,.0f}', ha='left', va='center', fontsize=10)
```

Sorting by value makes the chart easy to read. The loop reads each bar's length with `bar.get_width()` and writes that number 0.5 units past the bar's end, formatted by `f'{width:,.0f}'` with thousands separators and no decimals.